**`claude plugin validate` passed. So my plugin meets the Claude plugin directory's requirements and I can skip the portal validation?**

A pass from that command tells you less than that. Claude Code's `claude plugin validate` checks only that your plugin's files are well-formed, which means it catches syntax and schema errors. It does not look at what the Claude plugin directory requires for a listing, such as whether the plugin has a README and a license, or whether its name is already taken. Those requirements are checked by the **Validate** button in the developer portal at claude.ai/directory/manage. A plugin can print `✔ Validation passed` on your machine and still get findings in the portal's report, so run the portal validation before you submit.